With 100 free credits every month and no credit card needed, an Orshot account is what a user authorizes with before Claude can work on their templates. Authorization follows the initial connection step. Once both are done, the suggested first request is to have Claude list the user's templates or render a first image. This is the getting-started path Orshot gives for its connector in the Claude marketplace.